When his architecture firm announced that it would start tracking Claude Desktop use, Samir wondered whether the administrators would now see the drafts he discusses with Claude or the names of his project folders.

The firm uses usage analytics for a third-party (Desktop 3P) deployment, switched on in the Enterprise Admin Console. The usage reports that Claude Desktop sends never contain prompts or responses. They also exclude file names and file contents, tool names, tool inputs and outputs, folder or project names, connector names, and host names. What they do carry are counts and metadata, such as sessions, tokens, estimated cost, and the model identifier. Those counts are linked to Samir's Claude account, so administrators can see how much he uses the app from these reports, but not what he wrote.